Four questions decide whether a startup's problem statement is ready to validate: who exactly has this problem, how often does it occur, how severe is it, and what do those people do about it now? A statement lacking precise answers needs more work before validation begins. Claude is particularly useful for forcing this specificity and turning the statement into a testable hypothesis, according to the Idea stage chapter of Anthropic's "The Founder's Playbook: Building an AI-Native Startup."